A bakery owner lets Claude help with her shop's social media in Bolta, and she worries that a half-finished caption could go out to customers before she has read it. She wants a pause between Claude's plan and the moment something becomes visible.

"Bolta for Social Media checks" is a plugin listed in the Claude plugin marketplace on claude.com that addresses this. Its listing describes it as Bolta's checks in words: "Claude shows what will happen and waits for your yes before anything public, approved, turned down or final in Bolta." For the bakery owner, that description covers two steps: Claude first lays out what the action will do, and then it holds until she agrees. The listing has an "Add to Claude" link for getting the plugin.